**Q: I'm writing types for the Claude API batch results call. Is `MessageBatchIndividualResponse` the wrapper around the entire response?**

It isn't. `MessageBatchIndividualResponse` describes one line of the `.jsonl` file that `GET /v1/messages/batches/{message_batch_id}/results` streams, not the response as a whole. Model the full download as a sequence of these objects. Each has two fields: `custom_id`, a string you assigned to the request, and `result`, a `MessageBatchResult` giving the processing result for that request. A line for a request that expired looks like this:

```json
{"custom_id": "request-42", "result": {"type": "expired"}}
```

Deserialize every line separately into your `MessageBatchIndividualResponse` type.